Browsing Model Garden in the Google Cloud console, a Java developer spots Claude and decides to use it for a museum audio-guide script writer. He cannot tell what to install or how to get a first reply.

Claude models in Model Garden belong to Claude Models on Google Cloud (Google managed), the offering that Google operates as part of Google Cloud's Agent Platform. Its guide covers installing an SDK and making a first request:

https://platform.claude.com/docs/en/build-with-claude/claude-models-on-google-cloud/google-managed

He uses the Anthropic SDK for Java with `VertexBackend`, authenticates with Google Cloud credentials, and enables the Agent Platform API (`aiplatform.googleapis.com`) on his project. No Anthropic organization is involved. Requests differ from the Claude API format: `model` goes in the URL and `anthropic_version` goes in the request body. Models earlier than Claude 4.6 put `@` before the snapshot date, as in `claude-haiku-4-5@20251001`.